**Q: Research Desk rubric: financials have to come from the latest 10-K or 10-Q, right?**

Yes. In the Research Desk, the SEC-filings workshop sample in Anthropic's anthropics/cwc-workshops repository, the filing-analysis rubric has a criterion called "Numbers are grounded". It requires that revenue, growth and margin figures come from the company's most recent 10-K or 10-Q. The analyst's scorecard, a JSON file of its findings, identifies that filing through three fields: `filing_form`, `fiscal_period` and `filing_date`. Sourcing is only part of the test. The figures must also be consistent with each other, and the computed ones, growth and margins, must be arithmetically plausible given the values the company reported.